# Transient failures and missing connections in Claude Code cloud sessions

A cloud session that Claude Code launches from a local repository can fail at its GitHub step for a temporary reason or for a lasting one. The two call for different responses, and earlier versions confused them in both directions.

The temporary case produces a message ending in "The GitHub App preflight failed transiently (network or service hiccup) — retry in a moment to start from GitHub instead." It reports a pair of failures. The bundle of the repository couldn't be built or uploaded, and the preflight, which tests whether the cloud service can clone the repository from GitHub, hit a timeout, a network error, a temporary server error or a similar problem that a retry could clear.

The lasting case produces "GitHub isn't connected to your Claude account, so this repository can't be cloned in the cloud." It appears when a command such as `/autofix-pr` finds no GitHub account connected to the Claude account, or finds that the connection expired, and Claude Code refuses the launch.

Before v2.1.251, the temporary case received setup advice: the message ended with `Please set up GitHub on https://claude.ai/code` even when the check had failed only transiently, and setup steps can't clear that kind of failure. Before v2.1.268, the lasting case was presented as temporary: Claude Code called it a temporary failure of the Claude GitHub App check and recommended retrying or installing the app, although neither one connects a GitHub account.